# Questions from a New Claude Tag Channel Manager

**What am I now able to do?**
A channel manager in Claude Tag, the Claude app in Slack, is a member of the Claude organization named to set up specific channels. You do not hold the Owner role. For each channel assigned to you, you set the default model, add repositories, and manage credentials and plugins in the channel's own bundle.

**Which repositories can I add?**
Those that your own GitHub account is an admin of.

**Who creates bundles and decides where they apply?**
A bundle is a named set of connectors, repositories, allowed domains, plugins, and instructions. An Owner or a Claude Tag admin creates bundles on the **Bundles** tab under **Claude's access** at `claude.ai/admin-settings/claude-tag`, then adds the places each one applies to: all of Slack, a workspace, or a channel.

**Can our Claude Tag admin name a second channel manager?**
Yes, if that admin's role also sets **Identity & Access** to **Can manage**. With that setting, a Claude Tag admin can add channel managers and remove them.

**What does Claude retain in my channel?**
Channel memory holds the facts Claude keeps while working there. Some are things people asked it to remember, and others are notes Claude wrote itself. The entries are kept per channel.

**Does anything carry to other channels?**
From a public channel, Claude can also save workspace notes. It reads those notes in every channel in the workspace.